**Supplemental Disclosures for Residents of Brazil**

Supplemental Disclosures for Residents of Brazil was Section 12 of Anthropic's Privacy Policy when Anthropic expanded it, effective December 17, 2024. The expansion reflected Anthropic's use of Standard Contractual Clauses (SCCs) for international data transfers outside of Brazil. A later update, effective January 12, 2026, consolidated the policy's regional supplemental disclosures under Section 11.